To name the folder for a demand letter, the litigation-legal plugin in Anthropic's claude-for-legal repository joins three parts with hyphens: the type of letter, the counterparty, and a year and month. An illustrative payment demand to a counterparty called acme gives `payment-acme-2026-04`. The other examples in the `demand-letters/` README begin with `ceasedesist`, `breach`, `separation` and `preservation`. This folder name is called the slug, and its convention is written `[type]-[counterparty]-[yyyy-mm]`.